A Safety Case Transcript in Enterprise Frontier Safeguards (beta) gives reviewers a readable version of one prompt and Claude's response, but it isn't an exact copy of the message. Anthropic changes the content in three ways. MCP server tokens are redacted. Thinking blocks are removed. An image or a document can appear as a placeholder in place of the original content. A Transcript therefore won't always match what your application sent and received through the Messages API.